Chain 3 is the unattended overnight run in the Claude for Manufacturing plugin. The plugin's `approval-gates.md` file places three constraints on it: the run cannot ask anything, it must not block, and it must not decide for the user. The file adds two prohibitions. Chain 3 never applies a change silently, and it never presents a provisional figure as settled.